A drone-survey company has built an image for its map-annotation agent and needs the last line of the script that starts one container per job. The agent runs on Claude Managed Agents with a self-hosted environment, and `ant beta:worker poll --on-work` on the host invokes the script for each claimed work item. Five variables go into the container: the session, work and environment IDs, the base URL, and the per-session secret.

```bash
#!/bin/bash
ANTHROPIC_WORK_SECRET="$(jq -r '.secret // empty')"
export ANTHROPIC_WORK_SECRET
exec docker run --rm \
  -e ANTHROPIC_SESSION_ID -e ANTHROPIC_WORK_ID -e ANTHROPIC_ENVIRONMENT_ID \
  -e ANTHROPIC_BASE_URL -e ANTHROPIC_WORK_SECRET \
  my-sdk-worker-image
```

The secret has to be read from stdin and exported first, because `--on-work` leaves it unset. Inside the image, the SDK's `EnvironmentWorker` reads these variables through `handle_item()`. `ANTHROPIC_ENVIRONMENT_KEY` is absent from the list on purpose: it would expose every session in the environment.